**Code sessions over SSH with a named AWS profile on Bedrock**

Code sessions over SSH to Linux and macOS hosts were added in Claude Desktop v7.37095.0 (2026-11-24) for third-party (3P) deployments that use Bedrock with a named AWS profile. Claude Code signs in with the host's own profile of that name. The local computer's AWS credentials are not sent. The `sshHostAllowlist` setting limits which hosts people can open.